Position is a poor guide when you read structured outputs from Claude Sonnet 5.6. Code that grabs the first piece of text may get incomplete JSON, and code that expects fields in schema order may read the wrong one, as the model's fields can come in another sequence. Take the JSON from the final `text` block and look values up by key. Parsing can still fail: Python and TypeScript code should catch the JSON error that can come from `client.messages.parse()`.